**I assumed Rockhopper's search only matches file names. Is that so?**

It goes beyond names. With Rockhopper MCP, an AI assistant can search your enrolled files by name, by comment text or by version notes. Enrolled files are the ones in your Rockhopper workspace from Microsoft OneDrive, SharePoint or Google Drive. If you remember a phrase from a comment but not the file's title, that phrase is something the assistant can search on. After searching, the assistant can cite the specific version, change or comment it is drawing from, so its answer points to a particular item in the file's record.